**Briefing: what the Branchline listing offers and promises**

*What it is.* Branchline is a Claude plugin for people who work in a Git repository. Its page in the Claude marketplace, claude.com/marketplace/plugins/branchline, opens by describing its purpose: "See your repository's Git history live beside the chat." Git history here means the record of commits and branches that a repository has accumulated, and "live" means that the picture follows the repository as it changes.

*What it ships with.* Under the heading "What's included," the marketplace page names a single component. That component is register.tsx, and the page labels its type as Hook. No other component appears in that list.

*How it treats the repository.* The marketplace page states two behaviors in one sentence: "It updates by itself and never changes the repository without asking." The first half concerns the display, which refreshes on its own. The second half concerns the repository, which Branchline is said to leave unchanged unless it has asked. Both statements are the listing's own description of the plugin.

*How to get it.* The Branchline page carries an "Add to Claude" link, which opens in a new tab.

*Summary for a reviewer.* Branchline is a live Git history view that sits beside the chat, comes with one listed hook named register.tsx, refreshes itself, and, according to its marketplace page, asks before making any change to the repository.